**Q: I'm doing a big refactor with Claude Code, and honestly I'm worn out from approving every single file change and every `mkdir`. Is there a setting that lets those through?**

Use the `acceptEdits` permission mode. In that mode Claude Code automatically accepts file edits, along with common filesystem commands such as `mkdir`, `touch`, `mv`, and `cp`. Creating a folder, moving a module into it, and rewriting the imports are the kinds of steps it covers.

The automatic acceptance is limited by location. It applies to paths in the working directory or in `additionalDirectories`, so an edit or a `cp` aimed somewhere else falls outside what this mode accepts for you. If you want new sessions to begin this way, set `defaultMode` to `acceptEdits` in a Claude Code settings file.